**Q: I assumed MDM was the only way to get third-party inference settings onto Claude Desktop. Is it?**

It is one of three. Claude Desktop on third-party (3P) is the standard Claude Desktop app plus a managed configuration that activates third-party inference mode, and that configuration can reach devices through any of these delivery models:

- **Enterprise Admin Console**: Anthropic hosts it, and the app downloads each user's configuration when they sign in with their work account.
- **MDM profile**: you deploy the full configuration as a `.mobileconfig` or `.reg` profile, or as the Linux configuration file.
- **Bootstrap server**: devices get a minimal profile, and an HTTPS endpoint you operate returns each user's configuration at sign-in.

Which one fits depends on who hosts the settings, how much they vary between users and how often they change.